To see the first 20 members' effective spend limits from a terminal, an admin of a Claude Enterprise organization with usage credits enabled can run one curl command against the Claude Enterprise Admin API, currently in public beta:

```bash
curl "https://api.anthropic.com/v1/organizations/spend_limits/effective?limit=20" -H "x-api-key: $ANTHROPIC_ADMIN_KEY"
```

The variable `ANTHROPIC_ADMIN_KEY` holds an Admin API key that the Primary Owner created with the `read:spend_limits` scope. Omitting the header produces a 401 response, because authentication travels in `x-api-key`.